**Provisioning an MCP tunnel with one compose command**

With programmatic access, provisioning a Claude Platform MCP tunnel (research preview) takes one command once the identifiers are exported:

```bash
docker compose run --rm setup
```

That command starts a container from the `us-docker.pkg.dev/anthropic-public-registry/images/mcp-proxy` image, which the proxy also uses, and executes `/setup` with the arguments `init --api-url=https://api.anthropic.com --output=dir:/data --token-version=1`. The container is defined by the compose service named `setup`, which carries `profiles: ["setup"]`. The other two tunnel services in the file are `mcp-proxy` and `cloudflared`.